Archiving every workspace tied to a key doesn't free that key's record for removal from Claude. The condition is that no workspace uses the key, and a workspace in the archive still counts. Where the condition is met, removing the record is irreversible. The record in question is Claude's pointer to a customer-managed encryption key (CMEK) in your key management service, and the Claude Console action that removes it is **Delete encryption key**.